**To keep my coordinator update short, I plan to leave `version` off the entries I'm not touching. They'll stay where they are, correct?**

No. In Claude Managed Agents on Amazon Bedrock (beta), an entry in a coordinator's agent list that's sent with no `version` (C#, Go: `Version`) moves to that agent's latest version. An omitted version doesn't mean "unchanged".

Say the coordinator names an older version of a research agent on purpose, and you're updating the list only to adopt a support agent's new version. If the research agent's entry goes out without `version`, the coordinator moves to the research agent's latest version as well.

Since the update replaces the agent list, send every entry, change the version on the one you're updating, and keep the `version` of each other entry as it was.